Sensitivity slots are the `autoMode.environment` entries that name what the protective rules of Claude Code's auto mode classifier treat as high-risk. There are three. Sensitive data locations & audiences is the first. Sensitive remote targets lists the namespaces, hosts, or containers that count as production. Protected IaC scopes lists the infrastructure resources whose apply or destroy should always require you to name the change.